An operations director at a staffing-heavy company has budget approval for AI and has to say which departments go first and what the saved time is for. She looks for a company that has already made those choices.

Advantage Solutions, a North American retail solutions provider with 60,000 frontline teammates, is one such case. According to Anthropic's case study, it ran an enterprise AI diagnostic in Q1 2026, a review of the AI use cases already active in the business. After that diagnostic, it began deploying Claude Enterprise, Anthropic's offering for putting Claude to work across an organization, in three areas: workforce operations, finance and corporate communications. The stated purpose was to redirect manual hours toward training and customer-facing work. The order was diagnostic first and deployment second.